Maren, an in-house lawyer at a furniture manufacturer, has Claude's review of a supplier NDA finished and checked. The procurement manager who owns the deal wants to read it, and Maren's first instinct is to paste the findings into a long email and collect his questions by reply.

Claude Docs removes that step. It lets a team share and edit a review directly in Claude. A doc stays closed to other people until its author shares it, so the procurement manager can't open it yet. Maren clicks **Share** and gives him edit access. From then on, he can read the recommendation in the doc itself and raise his questions as comments, and the review stays in one place instead of being split across an email thread.